**How do I let Claude reach our planning tools for a forecast?**

New to this. I want Claude to work with the systems our finance team already uses when it builds scenarios. Is there one switch that opens everything up, and who decides what it can see?

The setup is per tool. For a forecasting task, you add a connector for each tool that you want Claude to use, so if you want it working with two systems, you add two connectors. Connectors are what let Claude work directly with your systems, and Claude is more powerful when it can do that. As for who decides: you do. Permissions and access remain under your control, including which tools you connect in the first place.